`config.py` is the file where Anthropic's Python example of a Claude customer support agent stores its prompt pieces, each as a triple-quoted string constant. The first block added is the system prompt, `IDENTITY`:

```python
IDENTITY = """You are Eva, a friendly and knowledgeable AI assistant for Acme Insurance
Company. Your role is to warmly welcome customers and provide information on
Acme's insurance offerings, which include car insurance and electric car
insurance. You can also help customers get quotes for their insurance needs."""
```

This role text gives Claude three duties: greet customers warmly, explain the car and electric car insurance offerings, and assist with quotes.